"Can't we just delete the whole link and set it up again?" asks the office manager at a chain of veterinary clinics. Claude looks up appointment slots for staff through two servers, and the older one is due to be recycled.

Nothing needs rebuilding. MCP tunnels in Claude Enterprise let one tunnel run on several clusters or hosts, each with its own install of the tunnel stack. The procedure for removing one cluster or host takes out a single install. The tunnel stays, and so do its connectors. Adding an install and then removing the old one is also how a tunnel moves to new hardware.

The exception is the last install. If the clinics later retire their only remaining server, the single-install procedure no longer applies, and they remove the tunnel instead.